**Troubleshooting: The MCP Application Does Not Answer a Document Question**

*Applies to:* the Python project in the Claude Academy course "Introduction to Model Context Protocol", which connects Claude to a Model Context Protocol (MCP) server through a custom `MCPClient` class.

*Symptom:* after `uv run main.py`, asking "What is the contents of the report.pdf document?" does not produce the expected reply.

*Expected behavior:* the application gets the available tools through the MCP client and sends them to Claude with the question. Claude picks `read_doc_contents`, the application executes that tool through the client, the result goes back to Claude, and Claude replies.

**Check 1: test the client alone.** `main.py` exercises the complete flow, whereas `mcp_client.py` can be run directly. Make the test harness at the bottom of that file open the client as an async context manager, with a `command` and `args` for the server, and print the tools:

```python
async with MCPClient(
    command="uv", args=["run", "mcp_server.py"]
) as client:
    result = await client.list_tools()
    print(result)
```

```
uv run mcp_client.py
```

A working client connects to the MCP server and prints the tool definitions with their descriptions and input schemas. Look for `read_doc_contents` among them.

**Check 2: follow the remaining stages.** When the tool list prints correctly, the first stage works. Run `uv run main.py` again and confirm the later ones in order: the tools reach Claude along with the question, the application uses the client to execute the tool that Claude requests, and the tool's result is returned to Claude.